An incident commander has been burned by an early "things are recovering" message that turned out to be a blip, and he wants bad news fast but good news verified. The weather routine in the fictional `weather-week.md` example of Anthropic's anthropics/oncall-kit repository treats the two directions differently. The routine reports checkout health as a mood. A worsening mood posts immediately, under the posting condition that the log calls gate 6: on Tuesday at 14:10 it posts "now overcast (was sunny)". An improving mood is held until a second cycle confirms it:

```
Tue 15:30  full cycle · mood computed partly_cloudy · HELD (improvement
           needs a confirming cycle) · skip
Tue 15:50  full cycle · hold confirmed · POSTED · trigger:
           "now partly_cloudy (was overcast)"
```

With the incident still open, the confirming cycle came 20 minutes later, and only then did the channel hear of the improvement.